One attestation should produce exactly one stored event, however many overlapping runs read it. That property can be tested directly on an integration that sends Compliance API activities to a security information and event management (SIEM) system. A person records an attestation, a statement about a security control. Repeated runs against `GET /v1/compliance/activities` continue until the resulting `org_security_control_attestation_updated` activity is saved. A further run then follows, and it should skip that activity's `id`. Passing both parts verifies the scheduled Security posture SIEM integration.